Crunched implemented its Claude integration in less than a day, according to Anthropic's case study of the company. Crunched is an AI Excel analyst for power users in management consulting, investment banking, private equity and investment firms. The case study lists the short implementation time among the outcomes, next to the time savings that Crunched's customers reported with Claude Sonnet 4.5.